A property-management platform uses Claude for four jobs: lease summaries, maintenance triage, listing copy and tenant replies. The lead wants to try only listing copy through AWS for a month and asks whether subscribing will shut off the direct Anthropic account or merge the bills.

Neither happens. Claude Platform on AWS, the Claude API platform accessed through an AWS account, gives the company a new Anthropic organization that is independent of its first-party one. Both can serve traffic at the same time, so no hard cutover is needed. Listing copy moves first, and the other three jobs follow whenever the team is ready, until the new organization carries everything.

Finance should expect two billing streams in the meantime. The existing organization keeps its current billing for the three jobs that remain, and listing-copy usage in the new organization is billed through AWS Marketplace.